An architect remembers a Zoom call in which the client and the engineer sketched a new stairwell layout together. He has forgotten the date and the meeting's title, and he needs the sketch before tomorrow's site visit.

Zoom for Claude, a connector in the Claude marketplace, handles both halves of his problem. According to its listing, users can search their Zoom meetings using natural language, so he can describe the call in ordinary words, for example "the meeting where we redesigned the stairwell." The connector also retrieves meeting assets, the materials that belong to a meeting, such as AI summaries, docs, recordings, and whiteboards. If the sketch was drawn on a whiteboard, it is among the kinds of asset he can ask for, along with the AI summary and the recording.